Someone proposes a new feature for a general-purpose note-taking app: summarizing clinicians' patient notes, which contain protected health information (PHI). The quickest route seems to be reusing a workspace where Anthropic retains no prompts and encrypted safety records go to the company's bucket, since that setup sounds like the strictest one available.

That workspace is on Enterprise Frontier Safeguards (EFS), the beta Zero Data Retention offering for Claude's most capable models, and it is the wrong destination for this traffic. EFS is not a HIPAA-eligible service. It is also not covered under a Business Associate Agreement (BAA), so having signed one with Anthropic does not extend to EFS.

The rule is direct: do not send PHI to a workspace that uses EFS. Because EFS applies to every request to every model in the workspace, picking another model there doesn't make the patient notes acceptable.